**How do I pass my API key when I call the Claude API for Message Batch results? Does it go in the URL?**

It goes in a header, not the URL. Anthropic's curl example for Retrieve Message Batch results on the Claude API sends the key as a bearer token: the `Authorization` header holds the word `Bearer`, a space, and the key.

```bash
curl https://api.anthropic.com/v1/messages/batches/$MESSAGE_BATCH_ID/results \
    -H 'anthropic-version: 2026-10-21' \
    -H "Authorization: Bearer $ANTHROPIC_API_KEY"
```

This form is for `api.anthropic.com`. The examples for other platforms authenticate differently: Claude Platform on AWS signs the request with AWS SigV4, and Google Cloud (Anthropic managed) uses a bearer token generated by `gcloud`.